MCP servers and MCP clients are two things that developers build with the Model Context Protocol, the open-source standard for connecting AI applications to external systems. An MCP server exposes a developer's data and tools. Building an MCP client means developing an application that connects to MCP servers.